**Q: Executive sponsors for AI teams can't cover a whole company. Has DoorDash solved scaling it?**

Not at the time of co-founder Andy Fang's Office Hours conversation with Boris Cherny. DoorDash was giving small experimental AI teams executive, VP-level sponsorship, and Fang said it had worked really well to make people feel safer, but he added, "We're still trying to figure out how to scale that." He described what he would ideally like to happen: as success examples crop up, DoorDash shares the written artifacts from them with various leaders, so that people can organically try to adopt the practices.